**`CLAUDE_RUNNER_SPAWN_REASON` (Claude Code 2.1.318)**

`CLAUDE_RUNNER_SPAWN_REASON` is an environment variable that Claude Code 2.1.318 added for the self-hosted runner. It is placed in the environment of the orchestrator's spawn-runner hook and says why Anthropic sent the request. Example values are `runner_lost` and `resumed`. When no reason was sent, the variable is left unset.